`thinking`, the Claude API request setting for model reasoning, should not be disabled or budgeted as a default cost cut. Some current Claude models reject a disabled or budgeted `thinking` configuration with a 400 error, so a change meant to save money can make requests fail. Check which thinking settings the target model accepts before making or proposing any change. When the goal is shorter reasoning, the effort parameter (`output_config.effort`, on models that expose it) is the control to use.